A logistics company runs a self-hosted Claude Managed Agents server for its route-planning agents. Six developers paste the same server API key into their shells, and that shared key is an administrator credential. The team lead wants each person to work under their own name.

Single sign-on with terminal login fits this. Single sign-on lets the server accept tokens from the company's OpenID Connect (OIDC) identity provider. Terminal login lets developers sign in through that provider and then use the `ant` CLI under their own identity.

Setup has four steps, split between two parties. The administrator registers an application in the identity provider and adds it to the issuer entry, the provider's block under `auth.issuers` in the server's settings file. Each developer then runs `cma-server-admin login` and points `ant` at the server by setting `ANTHROPIC_BASE_URL`.